**Q: How do I deploy the Month-End Closer managed agent? What env vars?**

Two variables are needed, `ANTHROPIC_API_KEY` and `GL_MCP_URL`. Export both, then run the deploy script with the slug `month-end-closer`. The script path is relative, so run it from the template's directory, `managed-agent-cookbooks/month-end-closer` in Anthropic's GitHub repository anthropics/financial-services:

```bash
export ANTHROPIC_API_KEY=sk-ant-...
export GL_MCP_URL=...
../../scripts/deploy-managed-agent.sh month-end-closer
```

The script `deploy-managed-agent.sh` uploads the skills, creates the leaf workers and calls `POST /v1/agents` with the resolved config. For examples of the steering events that you can send the agent, look at `steering-examples.json`, which ships with the template.